**What each MCP connector beta header supports**

The three headers below enable different versions of the MCP connector, the beta Messages API feature for remote Model Context Protocol servers. A pinned tool list is a fixed copy of a server's tools; images from tools are outputs such as charts and screenshots.

| Beta header | Pinned tool lists | Images from tools |
| --- | --- | --- |
| `mcp-client-2026-11-21` | Yes | Yes, except images the API leaves out |
| `mcp-client-2026-09-15` | Yes | No |
| `mcp-client-2025-11-20` | No | No |

Send just one of them, provided your platform accepts it.